A sales forecasting chat loads a large dataset into a Python variable on the first turn. The developer would like later turns to use that variable directly, without parsing the data again.

The Claude API's code execution tool, which runs Claude's code in a sandboxed container, can keep Python interpreter state such as variable bindings between requests. Three conditions apply. The tool version must be `code_execution_20260120` or later. Programmatic tool calling, in which code in the sandbox calls the request's other tools, must be in use. And later requests must reuse the container by passing back the ID from an earlier response's `container` object.

```python
tools=[{"type": "code_execution_20260120", "name": "code_execution"}]
```

Claude Haiku 4.5 is an exception. It accepts the newer tool types, but programmatic tool calling and state persistence aren't available on it, so they behave like `code_execution_20250825`.